Omar is stuck before his first trial run. He maintains an Agent Skill that turns support tickets into weekly digests, and he is trying to write a strict checklist of what each digest must contain without having seen one produced under test.

Agent Skills evals, the structured tests of a skill's output, postpone that checklist. When first writing test cases in `evals/evals.json`, an author defines only the prompts and the expected outputs, which are human-readable descriptions of success. The specific pass/fail checks are called assertions, and they are added after seeing what the first run produces, since an author often does not know what good looks like until the skill has run.

So Omar writes his prompts, describes each successful digest in a sentence, and runs them. Afterward he can add assertions such as "The report includes at least 3 recommendations".